**Keeping your own computer in a migrated Claude Science chat**

After moving a chat from the Claude Science app into Claude, adding a remote machine usually costs you your own computer in that chat, with no way to return to it. Opening a fresh chat in the same project avoids this and lets you use both; it also helps when the machine won't connect. If replacement is fine, name the machine connected with remote control in your request to Claude, then select **Allow**.